Rolling out a set of Claude Code plugins that is packaged as a bundle with dependencies takes an entry for the bundle plugin in settings. An administrator writes the bundle's name, an `@`, and the name of the marketplace (plugin catalog) it comes from, then sets the value to `true`. The settings key that holds this entry is `enabledPlugins`.

```json
{ "enabledPlugins": { "starter-bundle@your-marketplace": true } }
```

Here `starter-bundle` is a placeholder name.